Claude keeps telling a bakery chain's operations channel that flour arrives on Tuesdays, though the supplier switched days months ago. Shift manager Lucia corrects it in thread after thread and wants the stale note gone.

The note lives in memory, the notes that Claude Tag (Claude working in Slack) saves for channels, workspaces, and direct messages. There are two ways to remove it. Someone in the channel, such as Lucia, can tell Claude to forget the entry. An Owner can also delete entries from the memory files of the scope, the channel or workspace whose settings and memory are involved.

Either way, the entry is removed from what Claude reads and from the memory files view, and Claude keeps responding. It isn't fully erased, though: earlier versions of the scope's memory remain stored with the scope until the scope's data is deleted.